A designer, Elena, is reviewing an AI assistant that connects to file storage and email through the Model Context Protocol (MCP). In the current build, the assistant reads files and sends messages in the background, and testers say they can't tell what it touched.

The MCP specification, version 2026-07-28, speaks to this in its User Consent and Control principle. Users must explicitly consent to all data access and operations, and they must understand them. Users must also keep control over which data is shared and which actions are taken. Implementors should provide clear UIs for reviewing and authorizing activities. For Elena, that means designing screens where a person can see a proposed file read or email send and approve it. MCP cannot enforce this at the protocol level, so it falls to her application.